**`store.readiness_grace_seconds` in the Claude apps gateway**

`store.readiness_grace_seconds` is an option of the Claude apps gateway, added with Claude Code 2.1.282 on September 24, 2026. It lets the gateway's `/readyz` readiness endpoint stay ready while Postgres is unavailable for a short time. A database failover is an example of the kind of brief outage it was added to cover.